Helen has spent months trying to fill an engineering role that asks for an unusual mix of skills. Candidates who are strong programmers keep falling short on one technology in the list, and she wonders whether the job description is the problem.

Anthropic's article on the key benefits of transitioning to agentic coding argues that hiring strategies change once AI agents take on development tasks. Instead of searching for rare combinations of expertise, it says, a team can hire people with strong fundamentals and let agents bridge specialized knowledge gaps. The article adds that teams can then confidently tackle diverse projects without needing specialist developers for every technology stack. Applied to Helen's search, Anthropic's argument suggests weighting fundamentals over the rare combination and relying on agents to cover the missing specialty.